**Why a client resends everything after a 404 on a thread**

Sending only the newest messages works while the Claude API is still able to continue the message thread (beta, header `message-threads-2026-08-12`). Once it can't, a request with this field fails with a 404:

```json
"thread": {"type": "continue", "previous_message_id": "<previous id>"}
```

The way forward is a new create request that contains the full conversation, the unsent messages among them, along with `system` and `tools`. The `error_code` that calls for this replay is `thread_not_found`.